A support team lead asked for a chart of ticket volume and then went into a meeting. An agent reading the thread notices that the chart includes tickets from an internal test queue. He wonders whether he has to wait for the lead to come back, since the request was hers.

He can fix it himself. A chart that Claude Tag posts from the data warehouse can be corrected by anyone on the team, and the way to do it is to reply in the thread. He writes, "@Claude leave out the internal test queue," and Claude redraws the chart from that correction. If the exclusion should hold for later requests too, he would also ask Claude to remember it for the channel.